**"Close project" works for some librarians and not others**

A digitization tool for public libraries archives the agent's session when staff close a project. The developer checks that the session is `idle` first, yet some closes still fail.

The cause is an open workflow run, a background job of many agents in Claude Managed Agents (beta). While a run is open, archiving or deleting the session might return 400 whatever the session's status, and `error.details.error_code` can be `"workflow_run_open"`. The request might also succeed, which explains the inconsistency. A paused run lets the session go idle while the run stays open.

The dependable sequence starts with a `user.message` asking the agent to stop its runs, or with waiting until each run has ended. Waiting can be slow, since a paused run ends by itself only when its lifetime passes. Once the runs are over and the session is `idle`, send the archive or delete request.